**Checking whether proxy-only egress took effect on the Claude apps gateway**

Setting `CLAUDE_GATEWAY_PROXY_IS_EGRESS_BOUNDARY=1` doesn't guarantee that a Claude apps gateway on v2.1.277 or later is sending unresolved hostnames to its proxy. A non-empty `NO_PROXY` or `no_proxy`, an enabled `CLAUDE_GATEWAY_ALLOW_LOOPBACK`, or the absence of both `HTTPS_PROXY` and `HTTP_PROXY` leaves the gateway on its defaults, with a logged warning that names the variable. To verify success, read the boot log, with no change of log level needed, and look for this line:

```text
network: proxy <host> is the egress boundary
```